**Q: I was told request bodies never reach Anthropic through Claude Code's self-hosted Agent Proxy. Does that hold for GitHub when we use Anthropic-managed git?**

It doesn't. In sessions that use Anthropic-managed git, the proxy relays GitHub traffic to Anthropic, and from there it goes to GitHub. The request is sent whole: headers, cookies, query string, and body, less only the headers that the proxy removes. Anthropic also receives GitHub's response.

The claim you heard fits checks, the request descriptions that the proxy sends before forwarding, which today leave out request and response bodies. Relayed GitHub traffic is a different path. Bodies also reach Anthropic, or the provider that serves the site, when the request's host is Anthropic's.